**Code Review: A Contextual Retrieval Loop in Python**

The change under review asks Claude for a situating snippet for each chunk of a large document before indexing, a technique called contextual retrieval. It follows the pattern from Claude Academy's course on Claude with Google Cloud's Vertex AI.

```python
def add_context(text_chunk, source_text):
    prompt = f"""
Write a short and succinct snippet of text to situate this chunk within the
overall source document for the purposes of improving search retrieval of the chunk.

Here is the original source document:
<document>
{source_text}
</document>

Here is the chunk we want to situate within the whole document:
<chunk>
{text_chunk}
</chunk>

Answer only with the succinct context and nothing else.
"""
    messages = []
    add_user_message(messages, prompt)
    result = chat(messages)
    return text_from_message(result) + "\n" + text_chunk

num_start_chunks = 2
num_prev_chunks = 2

for i, chunk in enumerate(chunks):
    context_parts = []
    context_parts.extend(chunks[: min(num_start_chunks, len(chunks))])
    start_idx = max(0, i - num_prev_chunks)
    context_parts.extend(chunks[start_idx:i])
    context = "\n".join(context_parts)
    contextualized_chunk = add_context(chunk, context)
    retriever.add_document({"content": contextualized_chunk})
```

**Prompt.** Keep the `<document>` and `<chunk>` tags, which mark the two inputs. Keep the last line too: the reply is prepended to the chunk as is, so the prompt asks for the succinct context and nothing else.

**Call.** A fresh `messages` list holds a single user message. `add_user_message`, `chat` and `text_from_message` are the course's helpers and must be defined before this code runs.

**Return value.** The generated context comes first and the original chunk follows after `"\n"`.

**Slicing.** `min` handles documents shorter than `num_start_chunks`, and `max(0, ...)` stops the start index from going negative. The slice `chunks[start_idx:i]` ends just before the current chunk.

**Context selection.** Starting chunks show Claude the document structure, and preceding chunks give the immediate surroundings, while the prompt stays manageable. With these settings, chunk 9 of nine receives chunks 1, 2, 7 and 8. Setting `num_start_chunks = 3` gives chunks 1 to 3 plus 7 and 8, another workable selection.